**My team mostly uses monday.com for CRM and service rather than project boards. I assume the Claude Cowork plugin only covers work management?**

No, its coverage is wider than that. The monday.com plugin for Claude Cowork manages four kinds of monday.com content: boards, items, docs and forms. Its marketplace listing names five areas across which it does this, namely work management, CRM, dev, service and campaigns. CRM and service are both on that list, so a team that lives in those parts of monday.com falls within the scope that the listing gives for the plugin, alongside teams doing development or campaign work.